A logistics company books freight through an old carrier portal that only works by pointing and clicking. A developer there has been asked whether Claude could fill in the booking screens the way a clerk does.

Computer use, an Anthropic-provided tool on the Claude API, fits when Claude has to interact with GUIs (graphical user interfaces), web apps or other visual interfaces. Claude takes screenshots to see the screen, then issues mouse and keyboard commands to act on it.

The developer has one hosting decision to make, because computer use can be client-side or server-side. In the self-hosted form, the company runs the environment in which the portal is operated. In the Anthropic-hosted form, Anthropic runs it. A team wanting control of the environment would self-host, and a team not wanting to operate one would pick Anthropic hosting.